**Adding a remote tool server to claude.ai from the shell**

Priya, a backend developer on a paid Claude plan, works almost entirely in a terminal. Her team hosts a remote server that gives Claude extra tools over MCP, the open standard for such servers. She wants it connected on claude.ai without leaving her shell.

Claude Code 2.1.335 (December 3, 2026) added a command for this. On paid plans, it adds a remote MCP server as a claude.ai connector from the terminal:

```
claude mcp add --web
```

Priya also toggles servers inside sessions, and that release changed how. Running `/mcp enable` or `/mcp disable` in the terminal with no server name began opening the MCP screen. To change every server at once, she types `all`:

```
/mcp disable all
```

`claude --version` tells her whether her installation has reached 2.1.335.